**Our ops setup is full of odd, half-documented systems. Has anyone said how Claude Fable 5.2 copes with an environment it has never seen?**

One customer, quoted without a name on Anthropic's AI agents solutions page, addressed that situation. They said you can "throw Claude Fable 5.2 at new, ambiguous systems it has never seen before, and it will figure out how to actually work within them." They compared Claude Fable 5.2 to an incident commander that can send out faster models to get quick signals and coordinate. For this customer, the benefit was that the coordination burden no longer fell on them as the operator. It is one customer's account of their own experience.